Removing the cycle from an `input_schema` makes a custom tool with a recursive `$ref` usable for programmatic tool calling, the Claude API feature where Claude calls tools from code (`code_execution_20260120` or later). One method unrolls the recursion to a fixed depth and describes any deeper nesting in the `description` of the innermost level. Another replaces the recursive property with a plain `{"type": "object"}` whose `description` explains the expected shape.